**Final step of my agent: I want a plain-text summary with no more tool calls. Safest way, given I replay thinking?**

Keep the `tools` array as it is and set `tool_choice` to none:

```json
"tool_choice": {"type": "none"}
```

On the Claude API, preserved thinking checks that the conversation before each replayed `thinking` block is unchanged (the prefix check). The tool set is compared in that check, so removing `tools` mid-conversation is an edit. `tool_choice` is not part of the compared prefix today, so changing it turns tool use off and leaves the earlier thinking valid. Libraries, proxies and gateways should implement a "disable tools" option the same way and never by deleting `tools`.